**Troubleshooting: Errors After Switching from Claude Haiku 4.5 to Claude Haiku 5.5**

*Symptom:* Requests that worked on Claude Haiku 4.5 fail or behave differently once they target Claude Haiku 5.5.

**400 error on a request that sets `budget_tokens`.** Manual extended thinking with `budget_tokens` belongs to Claude Haiku 4.5. Claude Haiku 5.5 rejects it, because adaptive thinking is the only thinking mode the model supports. Remove the field. Adaptive thinking is active by default, so nothing needs to be added to enable it.

**400 error on a request with sampling parameters.** Claude Haiku 5.5 refuses non-default sampling values. On API version `2026-10-21` the rule is stricter: any value is rejected, including one that matches the default. Delete the parameters instead of resetting them.

**400 error on a request with assistant prefill.** Prefill means supplying the opening of the assistant's reply yourself. Claude Haiku 5.5 does not accept it, so drop the prefilled turn.

**Computer use stops working.** On the Claude API and Google Cloud, Claude Haiku 5.5 requires the `computer_toolset_20260801` toolset. Update the tool configuration carried over from Claude Haiku 4.5.

**Replayed thinking blocks are no longer valid.** Claude Haiku 5.5 has preserved thinking, under which a change to an earlier turn invalidates the thinking blocks you send back. Look for code that rewrites conversation history before replaying it.

**You wanted thinking turned off.** Send `thinking: {type: "disabled"}`, which Claude Haiku 5.5 accepts at effort `high` or below. The default effort of `medium` satisfies that condition.